Match-day commentary for a football statistics site comes from Claude Opus 5.6 on Microsoft Foundry (hosted on Anthropic). Tactical breakdowns run at `high` effort, and an empty `system` message lowers the level for score recaps. A migration to Microsoft Foundry (hosted on Azure) is now scheduled.

The lowering step uses per-message effort, a Messages API beta, and its model list shrinks in this move. The Azure-hosted option lists five models: Claude Opus 5.5, Claude Opus 5, Claude Sonnet 5.6, Claude Sonnet 5.5 and Claude Haiku 5.5. Five models from the Anthropic-hosted list are missing there: Claude Fable 5.2, Claude Fable 5.1, Claude Mythos 5.2, Claude Mythos 5.1 and Claude Opus 5.6.

To keep the mid-conversation switch, the site either moves to a listed model such as Claude Opus 5.5 or stays on the Anthropic-hosted option. The `mid-conversation-output-config-2026-07-01` header is needed in both cases.